**When the most recent activity date is empty (Small Business plugin)**

A skill looking for the latest activity on a CRM record may find the field empty, and Anthropic's Small Business plugin flags two such cases. Zoho CRM's `Last_Activity_Time` is frequently null on Leads even though Deals have it filled in. Salesforce's `LastActivityDate` gets its value from completed Tasks and Events, so it stays null if nothing was ever logged against the record. HubSpot's counterpart is `notes_last_contacted`. The field mapping in the plugin's `crm-of-record.md` groups all three under "Last touch".